Diego maintains a usage dashboard fed by his company's OpenTelemetry collector. One developer used to appear under an email address, and now some of her Claude Code records carry a different name.

The value he is seeing is `enduser.id`. With in-app Workforce Identity or Entra ID sign-in, configured in the Enterprise Admin Console, Claude Code 2.1.345 and later changes what goes in it. Unless **End-user attribution** is off, `enduser.id` holds the name from the in-app sign-in when its token names the developer. If the token doesn't, it holds the email address of the developer's Claude account. That email address is also the value while developers use their own credentials. Timing matters for Diego's charts: Claude Code sets `enduser.id` when it starts, so after a developer's first `/login`, the name shows up only from the next start.